**"Deploy Voyage AI models using AWS Marketplace"**

"Deploy Voyage AI models using AWS Marketplace" is the page in the MongoDB documentation that gives deployment instructions for Voyage AI models obtained through AWS. The models are offered on AWS Marketplace under MongoDB's seller profile. This is an additional way to get them, next to creating a model API key in MongoDB Atlas and calling them from Python, TypeScript or HTTP.